"It answered, so we're done," writes the developer of a moving company's packing-list generator after a test call to Claude. A reviewer asks which credential the call really used.

A reply is only half of the confirmation. In Workload Identity Federation with Idira Secure Workload Access (SWA), spiffe-helper writes a JWT-SVID (a short-lived JWT carrying a SPIFFE ID) to a file, and the Anthropic SDK exchanges it for an access token. This setup works when two results appear together:

1. Claude replies to a call run where the workload runs.
2. The **Authentication events** tab in the Claude Console, at `platform.claude.com/keys/workload-identity?tab=history`, shows a successful exchange.

If Claude replies but no exchange appears on the tab, the SDK used another credential. Unset `ANTHROPIC_API_KEY` and `ANTHROPIC_AUTH_TOKEN`, then run the call again.